**Worked example: restoring a saved conversation with the Claude PHP SDK (API version `2026-10-21`)**

An application keeps past turns in its database and rebuilds message objects before each request. Its old loader used two calls on the general message class:

```php
// Before
$turn = MessageParam::fromArray($row);
$next = (new MessageParam())->withContent('And the week after?');
```

Both lines throw "Call to undefined method" after the upgrade. The SDK now has a class for each role (`UserMessageParam`, `AssistantMessageParam`, `SystemMessageParam`), and these methods are called there. The role's class sets `role` itself. For a user turn, the loader becomes:

```php
// After
$turn = UserMessageParam::fromArray($row);
$next = (new UserMessageParam())->withContent('And the week after?');
```

When the role is known only at run time, `MessageParam::with()` is still available and picks the class from `role`. Its beta counterpart, `BetaMessageParam::with()`, works the same way. Named arguments carry over unchanged:

```php
$turn = MessageParam::with(role: $role, content: $text);
```

The beta path needs one more check. `clearAt` and `outputConfig` belong to `BetaSystemMessageParam` alone, so `BetaMessageParam::with()` drops both values when the role is user or assistant. A loader that passes them for every row keeps them on system messages only. The related enum moved as well, from `BetaMessageParam\ClearAt` to `BetaSystemMessageParam\ClearAt`.

Last come the imports and docblocks. `MessageParam\Content` is replaced by `MessageContentParam`, and `BetaMessageParam\Content` by `BetaMessageContentParam`. PHPStan types follow the new names, so an annotation that mentions `ContentShape` changes to `MessageContentParamShape`.